An in-house lawyer at a logistics company wants to know how a particular jurisdiction sorts AI systems into risk levels, but her firm's research database turns up almost nothing. She worries the assessment will quietly fill the hole with guesses.

The aia-generation skill in Anthropic's claude-for-legal AI governance plugin (ai-governance-legal) has a "no silent supplement" rule for this case. When a query to the configured legal research tool, whether Westlaw, EUR-Lex, regulator sites or a firm platform, returns few or no results for a regime's risk tiers or triggers, the skill instructs Claude to report what it found and stop. Claude is told not to fill the gap from web search or from model knowledge without asking first. The choice to accept lower-confidence sources belongs to a lawyer.